The Safety Cases IAM actions on Claude Platform on AWS are `RevealAccountComplianceReviewCases`, `RevealAccountComplianceReviewNotices`, `RevealAccountComplianceReviewItem`, and `RespondToAccountComplianceReviewCase`. They authorize the API for reviewing messages that automated safety monitoring flagged. All four are account-scoped and take `Resource: "*"`. They cannot be narrowed to one workspace or region, so grant them only to principals trusted with all of the organization's Safety Cases and flagged messages.